**Q: I've got an Anthropic MCP tunnel and I know its domain. So any MCP server URL under that domain should start working straight away, right?**

Only half of that holds. The routing part is correct: when the host of an MCP server URL is a subdomain of the tunnel's `domain`, the traffic goes through that tunnel, which is how Anthropic reaches MCP servers inside a private network. The tunnel will not carry that traffic straight away, though. An MCP tunnel refuses MCP traffic until it has a certificate, which the Anthropic Terraform provider (`anthropics/anthropic`) names `anthropic_beta_tunnel_certificate`. If a URL matches the domain but requests are refused, check whether the tunnel has its certificate yet.